**Verdict response: transport rules and extra fields**

The verdict response, sent by an AI security server to answer an Inference hooks request (Claude Enterprise only), is subject to four transport rules. The body has to be uncompressed. Anthropic reads 64 KiB of it at most. Redirects aren't followed. Cookies have no effect. Inside the JSON there is more freedom: fields that Anthropic doesn't recognize are ignored, so the server can return a richer object that includes its own data next to `action`, `deny_reason` and `reference_id`.